Back from two months of leave, a credit analyst has to catch up on a company that reports soon. She fears she has missed an acquisition, a lawsuit or a change of chief executive.

The `earnings-preview-single` skill in the S&P Global plugin (anthropics/financial-services) labels its recent-news search "MANDATORY — do not skip". Claude runs this query with the Kensho Grounding `search` tool:

```
[TICKER] [company name] recent news developments
```

Claude is told to record material news from the last 60 days: M&A, product launches, executive changes, regulatory actions, partnerships, legal developments, tariffs, or any event that could affect the upcoming earnings print or forward guidance. For each item it notes the date, the headline and the potential earnings impact. The results are appended immediately to `/tmp/earnings-preview/kensho-findings.txt`.